**Newcomer question: `client.batches()` or a separate library?**

*A teammate said the Claude API has batch processing. I'm new to the Anthropic Java SDK and can't tell whether I need another dependency or where on the client to look. Autocomplete right after `client.` didn't make it obvious.*

Look one level deeper. The Anthropic Java SDK supports batch processing, also called message batches, under the `client.messages().batches()` namespace. You reach it by calling `messages()` on your `AnthropicClient` and then `batches()` on the result:

```java
import com.anthropic.client.AnthropicClient;
import com.anthropic.client.okhttp.AnthropicOkHttpClient;

AnthropicClient client = AnthropicOkHttpClient.fromEnv();
var batches = client.messages().batches();
```

That support is part of the SDK itself, so you use the same client that sends your ordinary messages. To list your batches and page through the results, use the SDK's pagination support.